**Porting note: taking Claude user profiles from Microsoft Foundry to Amazon Bedrock**

Suppose your product attributes Claude requests to end customers on a Microsoft Foundry deployment hosted on Anthropic, and you are now adding Amazon Bedrock. The user profiles, one per end customer, already live in your Claude API organization. Keep them there, and each customer retains a single ID. Three things change.

**Placement.** Foundry reads the ID from the `anthropic-user-profile-id` header. Bedrock expects it in the request body.

**Linking.** For Foundry, your Anthropic account team linked the organization that holds your Foundry resource. For Bedrock, each AWS account that sends IDs gets its own link. Start the link from AWS if you want Enterprise Frontier Safeguards or zero data retention for that account; otherwise use the Verification Portal. Tell your account team which accounts you linked. The portal allows only a limited number of links, and the account team handles any beyond that.

**Feedback.** On Foundry, sending the ID of a profile from your Claude API organization returned a `400` until the link existed, which may have taught your team to read a success as validation. That habit does not transfer. Platforms differ in how they check: some verify the ID on every request, whereas Bedrock and Claude Models on Google Cloud (Google managed) can respond successfully without confirming that the ID is yours.

Bedrock does catch format errors. On the requests that can carry a user profile ID, a malformed one gets a `400`. An ID that is well formed but matches none of your profiles may pass through, so a passing smoke test on Bedrock says nothing about whether the right ID was sent. Compare the outgoing ID with your own customer record during the port.